`csae_report` is the Access Transparency `reason_code` stating that content was preserved as evidence for a child safety (CSAE) report. A second preservation code, `policy_violation_investigation`, states that content was preserved during a Trust and Safety policy-violation investigation. On Claude Platform, preservation means that Anthropic keeps specific content beyond the standard retention window, and Access Transparency logs it on the Compliance API Activity Feed. The other two codes in the set, `safety_review` and `incident_response`, describe content being viewed.